# Post-incident review: users canceled jobs that were still running

**System.** A code-migration agent on Claude Fable 5.1 uses the Messages API with the beta setting `thinking.display: "updates"`. Its interface prints progress updates, the brief notes that the model writes between tool calls, as a status line.

**What happened.** The team raised the effort setting and gave the agent larger repositories in the same week. The status line then stayed unchanged through long stretches of work, and users canceled jobs that they believed had stalled.

**Causes.**

1. Both changes reduced the number of notes. Claude Fable 5.1 writes fewer progress updates at higher effort, and it also writes fewer during long chains of tool calls.
2. The system prompt said nothing about updates, so the model had no instruction on when to write them.
3. The interface showed a stall warning after a short gap in the stream. A pause of several seconds ahead of a progress update is normal when streaming, so the warning appeared during healthy runs.

**Fixes.**

- The system prompt now names the moments when an update is wanted, including before the first tool call and at the end of the task.
- The agent loop counts tool-calling steps that produce no update. When a turn stays quiet despite the system prompt, the loop sends a turn-scoped system message that asks Claude Fable 5.1 for an update.
- The stall warning no longer fires on a gap of several seconds.